To let agents use data that mostly sits in systems of record designed for a human at a screen, investment firms' data teams now expose it as tools. The list covers data warehouses, portfolio-company metrics, the deal pipeline, positions, the security master, and tick stores, and who can reach what is determined by team and business unit. Anthropic describes this shift in its guide "The AI investment firm."